**Q: Our platform team issues workload identities through a commercial SPIFFE product. I heard Anthropic's federation only works with SPIRE. Are we out of luck for the Claude API?**

You heard wrong. Anthropic's Workload Identity Federation (WIF), which lets SPIFFE workloads authenticate to the Claude API, federates with any SPIFFE implementation as long as it emits OIDC-compatible JWT-SVIDs, the signed JSON Web Tokens that carry a workload's identity.

The two names often get blurred. SPIFFE is the CNCF standard for issuing identity to workloads. SPIRE is the open-source reference implementation of that standard, and it is one issuer among several: a number of commercial products also produce SPIFFE-conformant identities. What you need to check with your vendor is whether the product can emit OIDC-compatible JWT-SVIDs.